**Can I "warm up" a JSON schema once at deploy time and be done?**

*Plan: send one request with our large output schema on startup, so no user of our Claude API app ever pays the compile cost.*

Don't count on that being permanent. With structured outputs, the API compiles a JSON output schema before Claude runs, and for a large schema that step can add latency. Compilation happens after any change to the schema, and editing only a `description` counts as a change. It can also happen again with a schema you haven't touched.

So a startup request can't guarantee that later requests skip the step. Allow for that latency in your client, and avoid altering the schema text from one request to the next. Some rules and limits differ on Claude 5.5 and earlier models.